An endpoint administrator, Farah, has protection software on every company laptop, but it only raises alerts and never stops anything. Her researchers are about to start under Specialized Access in Anthropic's Cyber Verification Program.

Alert-only settings fall short of the Managed Devices and Malware Protection requirement. Approved Users (people approved under the grant) must reach the Granted Workspace only from devices the customer controls, never personal ones, and those devices must get automatic or regularly scheduled operating-system updates. Each device must be managed by the customer and run one of two protections:

- application allow-listing or deny-listing in enforce mode, or
- an endpoint detection and response agent in block or prevent mode.

Farah can switch her agent to block or prevent mode. Alternatively, a managed virtual desktop or enclave that meets this standard also qualifies.